Claude Code, as the primary AI agent across Salesforce engineering, is tied to two productivity figures in Anthropic's Salesforce case study, originally published Oct 26 2026. Over the preceding year, pull requests merged per developer rose 79%. The study reported that this lifted effective output per developer by 151% year over year.